**Worked example: reviewing requests and tickets with the Epiq Access plugin for Claude**

Consider a user of the Epiq Access platform who has added the Epiq Access plugin to Claude and wants to review outstanding work. The user has submitted some work requests, belongs to a team that has its own, and may have support issues open. Every prompt below is one that the plugin's marketplace listing gives as an example.

The review starts with the user's own submissions: "Show me my open work requests." Tracking submitted requests is one of the uses that the listing describes.

Next comes the team. Typing "Show my team's work requests" draws on the plugin's ability to monitor requests across projects.

Suppose that one of those requests needs a decision. The plugin supports viewing, approving and rejecting requests, so the user can look at the request and then write "Approve request 12345." Rejecting it is the other supported outcome.

The last check concerns support. Asking "Do I have any open tickets?" is the listing's example for checking support issues and their status.

One condition covers all four prompts. The listing claims that the plugin ensures data security and governance by applying the same permissions and controls as the Epiq Access platform. On that claim, the user's questions about requests and tickets, and the approval of request 12345, fall under the permissions that apply in Epiq Access itself.